**Sorting retry failures in an error handler**

An error handler for retries of refused Claude requests can branch on the first characters of the message. Messages about the credit token, such as an expired or mismatched one, share a fixed opening, and a 400 that starts any other way came from the fallback model checking the request itself. The opening to test for is `fallback_credit_token:`, which belongs to the fallback credit beta (`fallback-credit-2026-07-01`). Since token errors are 400 `invalid_request_error` responses unless documented as something else, status 400 can mean either kind of failure.